The feature lifecycle policy in SEP-2596 (created 2026-04-17) applies to features of the Model Context Protocol (MCP) core specification. Five kinds of feature fall under it: protocol messages, capabilities, transports, schema types, and normative behavioral requirements. Three things are outside its scope: SDK-specific APIs, which have an independent lifecycle; registry policies; and the revision lifecycle of the specification document (Draft, Current, Final), which the MCP versioning guide defines.